**The Add from GitHub option in a Claude chat**

**Add from GitHub** is the item in a Claude chat's **+** menu that adds a repository to the conversation through the GitHub integration. It appears only after your GitHub account is connected to Claude. If it's missing, go to https://claude.ai/customize/connectors/integration-github, select **Connect** or **Add** (whichever the page shows for GitHub), and open the **+** menu in the chat again. On Team and Enterprise plans, connecting works only while GitHub is turned on for your organization.